The event type `span.outcome_evaluation_ongoing` belongs to the span events of Claude Managed Agents (beta), the observability markers used for timing and usage tracking. Its role is that of a heartbeat: it shows up while an outcome, the goal defined for the agent, is being evaluated. By the time it arrives, `span.outcome_evaluation_start` has already announced that the evaluation began. Completion of the cycle is reported separately, by `span.outcome_evaluation_end`.